**Post-incident review: a dataset job that restarted in an empty container**

*Scenario.* In this illustrative case, a Python service calls `claude-opus-5-6` through the Claude Messages API with a custom Agent Skill (a folder of instructions, scripts and resources uploaded to the team's workspace) and the code execution tool. The job generates a large sample dataset and then processes it.

*What went wrong.* One response came back with `stop_reason` set to `pause_turn`, meaning the API had paused a long-running Skill operation. The service correctly returned the response as-is so that Claude could continue its turn, but its `container` object held only `skills`. A continuation without the container ID runs in a new container, so the files written before the pause were lost.

*Rejected theory.* An engineer suspected that only Anthropic Skills such as `xlsx` can reuse a container. Custom Skills can too, with an identical `container` shape.

*Fix.* The loop inspects `stop_reason` after every call, allows at most ten continuations, and carries the ID forward:

```python
client = anthropic.Anthropic()
skills = [{"type": "custom", "skill_id": "skill_01AbCdEfGhIjKlMnOpQrStUv", "version": "latest"}]
tools = [{"type": "code_execution_20250825", "name": "code_execution"}]
messages = [{"role": "user", "content": "Generate and process a large sample dataset"}]
max_retries = 10

response = client.messages.create(
    model="claude-opus-5-6", max_tokens=4096,
    container={"skills": skills}, messages=messages, tools=tools,
)

for _ in range(max_retries):
    if response.stop_reason != "pause_turn":
        break
    messages.append({"role": "assistant", "content": response.content})
    response = client.messages.create(
        model="claude-opus-5-6", max_tokens=4096,
        container={"id": response.container.id, "skills": skills},
        messages=messages, tools=tools,
    )
```

Each pass appends the whole `response.content` as an assistant message and resends unchanged `skills` and `tools`.